A museum's web developer has a PDF guide about planet Earth and wants visitors to ask questions about it, with every answer pointing back to the guide. She has the file loaded as base64 data in a Python variable called `file_bytes` and needs the exact shape to send to Claude.

Citations in the Claude API fit this goal, because they let Claude reference the parts of a provided document that support its answer. The document block for a PDF with citations switched on is:

```python
{
    "type": "document",
    "source": {
        "type": "base64",
        "media_type": "application/pdf",
        "data": file_bytes,
    },
    "title": "earth.pdf",
    "citations": { "enabled": True }
}
```

The `source` object uses type `base64` and media type `application/pdf` and holds the file data. The `title` names the document readably, and `citations` asks Claude to track where each piece of information was found.